Four fields are required on every `search_result` block, the Claude API structure for content that Claude can cite. `type` must be the string `"search_result"`. `source` is a string that says where the content comes from. `title` is a descriptive string. `content` is an array of text blocks with the actual material.

```json
{
  "type": "search_result",
  "source": "https://example.com/article",
  "title": "Article Title",
  "content": [{"type": "text", "text": "..."}],
  "citations": {"enabled": true}
}
```

The fifth field in this example, `citations`, is optional.